**Follow-up questions about data a Skill already built**

*Chat app here. The user asks the Excel Skill to build a dataset, then asks about it in the next message. I send the same Skill list both times, so I assume it's one environment?*

Reuse comes from the container ID, so send that as well. With Agent Skills on the Claude Messages API, take the ID from the earlier response and put it in the next request's `container` object next to the Skills. Include the code execution tool again. In the Python SDK:

```python
response2 = client.messages.create(
    model="claude-opus-5-6",
    max_tokens=4096,
    container={
        "id": response1.container.id,
        "skills": [{"type": "anthropic", "skill_id": "xlsx", "version": "latest"}],
    },
    messages=messages,
    tools=[{"type": "code_execution_20250825", "name": "code_execution"}],
)
```

Here `messages` holds the conversation so far plus the new question.